# Decision guide: admin choices for Claude for Microsoft 365 on third-party platforms

Use these questions when the Claude add-ins connect through Amazon Bedrock, Google Cloud Vertex AI, Microsoft Foundry, or an LLM gateway.

**Are you deploying Claude for Outlook?**
If so, Microsoft Graph consent is required on every platform, since Graph is how the add-in reads mail and calendar data. It is a single tenant-wide grant, made by a Global Administrator or a Cloud Application Administrator. Schedule it before deployment so that users aren't asked one by one. The resulting Graph token never travels to your gateway or to Anthropic. It stays in the user's Outlook client.

**Does your policy allow consent to a third-party multi-tenant application?**

| Answer | What to do |
| - | - |
| Yes | Grant consent through Anthropic's app. |
| No | Register your own single-tenant Entra application with the same delegated Graph permissions, and give the setup wizard its client ID as `graph_client_id`. |

**Is configuration shared or per user?**

| Configuration | Assignment in the Microsoft 365 Admin Center |
| - | - |
| Identical for all users | "Entire organization" |
| Written as per-user attributes | "Specific users/groups", covering exactly the configured users |

Assigning a per-user setup too widely leaves the extra people with an add-in that has no configuration. Don't treat assignment as access control for Bedrock direct, the path where the add-in calls Amazon Bedrock without intermediaries. Who can use the AWS role is not limited by this choice.

**Do you already manage Claude Desktop from the Enterprise Admin Console?**
In that case the same console can manage Claude for Microsoft 365 too.